An operations lead at a wealth management firm is mapping which data feeds a reporting process will need, and in what order. Before drawing anything, he wants to see the stages that Claude goes through from the first request to the finished file.

Anthropic's client-report skill, in the anthropics/financial-services repository, defines an eight-step workflow:

1. Report parameters
2. Performance summary
3. Allocation overview
4. Holdings detail
5. Market commentary
6. Activity summary
7. Planning notes
8. Output

The first step settles the client, period, accounts, benchmark and branding. Steps two through four fill tables of returns, asset classes and individual securities. Step five is written commentary on markets, step six lists trades, cash flows, income, fees and rebalancing, and step seven covers goals and next actions. The last step produces a PDF, a Word document and, optionally, an Excel data appendix.